# Why does my sandbox configuration contain an IP address?

*A reader asks:* Everything else in my cluster finds services by name. Why does `closed` mode in self-hosted Claude Managed Agents on Kubernetes want the server's IP?

Name resolution is what the mode removes. With `egress.mode: closed`, a sandbox pod (the pod where a session's tools run) reaches your servers and the dispatcher that assigns its work, and no DNS server. You therefore supply the mapping from name to address yourself. Once the server is installed, read its address:

```bash
kubectl -n cma-server get svc cma-server -o jsonpath='{.spec.clusterIP}'
```

Put the result in `address` below. This block takes the place of the entire `egress` block in `cma-values.yaml`:

```yaml
egress:
  mode: closed
  closed:
    hosts:
      - name: cma-server.cma-server.svc
        address: 10.96.0.20   # your server's address
  cmaServer:
    pods:
      namespace: cma-server
      matchLabels:
        anthropic.com/role: server
    port: 8400
```

The `cmaServer` part stays. It picks out the server pods by namespace, label and port, which opens the path to them. When the server values file sets `earlierNames: true`, the Service is called `cma-onprem`, and that name belongs both in the `kubectl` command and in the `name` value.

*Follow-up:* Could I leave a DNS cache on the node as a convenience?

Not if sandboxes can reach it. On every kind of cluster, a `closed` sandbox that can reach a DNS server on its node, such as NodeLocal DNSCache, does not start. Turn that cache off, keeping in mind that it can also answer at the cluster DNS address, and adjust any `gke.dns` value in `cma-values.yaml` to match. Azure Kubernetes Service (AKS) users turn off LocalDNS in the same situation, and they have AKS-specific `closed` mode requirements to satisfy before anything else.